`default_role` and `audiences` both matter when single sign-on is used across several self-hosted Claude Managed Agents deployments. In a deployment dedicated to one trust level, set no `default_role`, and give a role only to the callers allowed at that level. For `audiences`, give every deployment entries that no other deployment lists. A deployment configured this way refuses tokens meant for the other deployments.